# Incident report: the build helper that never ran a command

**Summary.** Our build helper, written against the Claude API Messages endpoint, was given the bash tool and the text editor tool. In its first trial it changed no files and ran no tests.

**What we saw.** The response ended with `stop_reason: "tool_use"` and contained a `tool_use` block, which is Claude's structured request to run a tool. Our code looked only for text and then exited.

**Root cause.** We assumed that a tool designed by Anthropic is also executed by Anthropic. Claude Platform has three categories. Tools that we define have our schema and our execution. Server tools execute on Anthropic's infrastructure without any handler from us. Between them sit Anthropic-schema client tools: memory, bash, text editor, computer use and browser use. Claude is trained on their published schemas, yet the application has to perform each call and reply with a `tool_result`.

**Contributing confusion.** We had mixed up bash with code execution. The code execution tool is the server-side option, running Python and Bash inside a sandboxed container for data analysis and file generation. The bash tool is client-side and runs shell commands in a persistent session that keeps its state.

**Actions.**
1. Write a bash handler that runs the command and returns a `tool_result`.
2. Write a text editor handler so Claude can view and modify text files while debugging, fixing and improving code.
3. Budget a third handler before adopting the memory tool. It saves and retrieves information across conversations in files that we control, and those calls are ours to run as well.